A request that the Claude API does not allow for the credential in use is answered with HTTP 403. This differs from a 401, whose common cause is an invalid or missing API key and whose type is `"authentication_error"`. The 403 response is non-retryable, and the error type string it carries, which SDK code reads through `.type` (Java `.errorType()`, Go `.Type()`), is `"permission_error"`.